headless-checkout-integration is a skill in the Xsolla AI Toolkit, a plugin in the Claude marketplace on claude.com. It integrates Xsolla Headless Checkout, which the skill's description calls a fully customizable, client-controlled payment UI. Headless Checkout is built on the `@xsolla/pay-station-sdk` JavaScript SDK, and the description states that card data stays isolated in secure iframes.